A CFO looks at two mismatches, one of a fraction of a bitcoin and one of several thousand units of a minor token, and asks which one matters more in money.

Token counts alone cannot answer that, and the tres-recon-gaps skill in the TRES Finance plugin for Claude Code converts each row into a fiat amount. It draws on the TRES Finance `assetBalance` query, which returns `calculatedBalance`, `historicalBalance`, `reconciliation` and `fiatValue`, the last containing `value`, `unitPrice` and `fiatCurrency`. The `reconciliation` field is the gap measured in tokens. For each row Claude computes:

```
fiatGap = reconciliation (token gap) × fiatValue.unitPrice
```

The skill requests these balances with currency `"usd"`, so both of the CFO's rows end up as dollar figures that can be compared directly.